While clearing out a test file from her Amazon S3 bucket, a developer at a recipe-planning service deletes it and then finds an older copy still listed. She wants it gone today.

Her bucket is customer-owned storage for Enterprise Frontier Safeguards (EFS), in beta on Claude Platform, and the leftover copy is expected. The setup file's `ReviewExpiryDays` (`review_expiry_days` in Terraform) sets the days until Safety Case files and your team's responses expire. Once such a file is expired, replaced, or deleted, it remains as an earlier version for that same number of days again. At the default of 2,555, the earlier version stays another 2,555 days. A summary's earlier version lasts at most 3 days. To remove the file at once, she deletes all of its versions.